# Worked example: a status panel for a chat app built on the Python Agent SDK

A developer has a chat interface that uses `ClaudeSDKClient` and wants a panel that shows MCP server health and context usage. Two client methods supply the data: `get_mcp_status()` and `get_context_usage()`.

```python
def build_panel(mcp, usage):
    # mcp comes from get_mcp_status(), usage from get_context_usage()
    return {
        "servers": {s["name"]: s["status"] for s in mcp["mcpServers"]},
        "model": usage["model"],
        "bars": [(c["name"], c["tokens"], c["color"]) for c in usage["categories"]],
        "latest_response_usage": usage.get("apiUsage"),
    }
```

**Servers.** Every `McpServerStatus` entry has `name` and `status`, so direct indexing is safe. The panel needs five labels, for `"connected"`, `"failed"`, `"needs-auth"`, `"pending"` and `"disabled"`.

**Bars.** The `ContextUsageResponse` includes the payload that Claude Code renders for `/context` in an interactive session, which is why drawing fields such as `color` and `gridRows` sit beside the token counts. Each `ContextUsageCategory` has `name`, `tokens` and `color`, and may have an `isDeferred` flag. The other required keys the panel could use are `totalTokens`, `maxTokens`, `rawMaxTokens`, `percentage`, `isAutoCompactEnabled`, `memoryFiles`, `mcpTools`, `agents` and `gridRows`.

**Latest usage.** The developer names the last field `latest_response_usage` because `apiUsage` covers the most recent API response and does not accumulate over the session.

**Refreshing.** To build the context payload, Claude Code sends several token-counting API requests. The app's cost tracker reads the message stream, where these requests do not appear, so it will not count them. On the Anthropic API they are not billed.